Lena runs a small window-cleaning company and has a list of fixes. Some take five minutes and some take weeks, and she keeps doing the quick ones first. She wants to know how a growth report from Claude would order them.

The growth-pulse skill's output template, in Anthropic's Small Business plugin, shows the intended shape through a made-up July example. Its headline names the problem: lead volume is the best all year, and the funnel is losing leads at the quote stage. Its actions are "ranked by money, not by ease." First comes fixing quote-stage follow-up, worth about USD 10,000 and called "the largest number on the page". Answering inbound leads faster comes second, and holding paid-social spend comes third. For Lena, the most valuable fix leads even if it is not the simplest.